**Q: I always assumed that any new tool wipes the prompt cache on the Claude Messages API. Is that still true?**

It's true if you edit the `tools` array, which comes first in the cached prefix. With the `inline-tools-2026-09-15` beta header there is another route: append a `role: "system"` message holding a `tool_addition` block with the new tool's full definition. Because `tools` and all prior messages go out exactly as before, the cache keeps hitting, and the appended message is the only new input to process.

One exception exists. When `tools` contains no non-deferred tool, for example because every entry has `defer_loading: true`, the first tool you define this way costs one full cache miss. Keeping at least one non-deferred tool in `tools` avoids that.